A conference-speaker toolkit needs a smoke test: one short Python script proving that Claude can turn a single sentence into a PowerPoint deck, with renewable energy as the sample topic.

Anthropic's pre-built `pptx` Agent Skill does the job. Agent Skills are folders of instructions, scripts, and resources that run through the code execution tool in the Messages API. With the Anthropic Python SDK and `claude-opus-5-6`:

```python
client = anthropic.Anthropic()

response = client.messages.create(
    model="claude-opus-5-6",
    max_tokens=4096,
    container={
        "skills": [{"type": "anthropic", "skill_id": "pptx", "version": "latest"}]
    },
    messages=[
        {"role": "user", "content": "Create a presentation about renewable energy"}
    ],
    tools=[{"type": "code_execution_20250825", "name": "code_execution"}],
)
```

The `container` argument selects the Skill, and `tools` supplies the code execution tool that Skills require. The deck comes back as a `file_id` inside code-execution tool result blocks and must be downloaded with the Files API.